In a huge legacy codebase, Gabriel notices that some requests to his plugin's language server fail after exactly one minute, although the server would have replied given more time.

That minute is the default of `requestTimeout`, an optional field in a server config under `lspServers` in a Claude Code plugin manifest, `.claude-plugin/plugin.json`. It is a positive integer counting the milliseconds Claude Code waits for the language server to answer a request. The default is `60000`, which means a request the server never answers fails after 60 seconds. The field requires Claude Code v2.1.288 or later. Gabriel doubles the wait:

```json
{
  "lspServers": {
    "go": {
      "command": "gopls",
      "args": ["serve"],
      "extensionToLanguage": { ".go": "go" },
      "requestTimeout": 120000
    }
  }
}
```

The wait for the initialize request at launch has its own field, `startupTimeout`.